Before letting the estimating team try a new tool, a plant's IT administrator wants to know whether it will post prices into the business system and who will see the shop's rates.

The quote-build skill in Claude for Manufacturing writes nothing back to the ERP. It can read NetSuite or Infor M3 for cost and purchase history, but the quote itself is a document the estimator files and sends. Rates such as labor and burden are resolved according to `shared/secret-config.md`, the plugin's shared file, and are shown only where its audience rule allows.

The skill produces two documents, a customer-facing quote and an internal cost-basis sheet. The margin line appears on the internal sheet, where an estimator who is negotiating can see how much room there is, and never on the customer-facing quote.